Moments when no thread is doing anything are compatible with an active session in Claude Managed Agents (beta). As long as a workflow run (one execution of an agent-written multi-agent program) is running, the session is expected to keep the status `running` through such gaps. The status changes when the pause involves you: with no thread working and a thread waiting for an answer from your client, the session turns `idle` and gives `requires_action` as its reason.